The label **Account managed by AWS** in the Claude Console sidebar tells an organization which directions to follow when setting up customer-managed encryption keys (CMEK), the feature for encrypting certain stored Claude data with the organization's own key. Such an organization still uses an AWS KMS key. It skips the general AWS KMS setup, however, and follows the dedicated instructions for Claude Platform on AWS.